A file can be stored without any verdict from the Inference hooks endpoint, and the Claude Compliance API can report the cause on the `claude_file_uploaded` activity as `"circuit_breaker_tripped"`, `"failed_open"` or `"unspecified"`. That cause is in `inference_hooks_not_checked_reason`. A missing value fits a checked file, but it also fits four other cases: shadow mode, a file excluded by the Inference hooks rollout percentage, an upload to which no check applies, and a record older than the field. Treating a missing value as evidence of a check is therefore a mistake.